A workload's `organization_id`, `workspace_id`, `base_url`, and `authentication` block, together with a `version` field, can be checked into a repository or baked into a container image, because the Claude SDK profile file that holds them is non-secret. Cached access tokens are stored elsewhere, in a separate credentials file that is secret. The shareable file sits in the `configs` folder of the SDK's configuration directory and takes the profile's name: `<config_dir>/configs/<profile>.json`.